A second-year student has reviewed cards every morning in a dedicated app since college, and a classmate suggests she move everything into the tool they use for chat-based studying. The flashcards skill in the law-student plugin of Anthropic's claude-for-legal repository advises against dropping her routine. It lists replacing Anki among the things it does not do, and says: "If you already have a flashcard habit, keep it."

The skill has a narrower purpose. It is for moments when a student is already in chat and wants to drill without switching apps. It uses simple Leitner-style buckets, stages a card moves through, rather than a full spaced repetition system. She can keep Anki for her daily habit and run `/law-student:flashcards` when a quick in-chat drill is convenient.